# Reviewing four Claude Approvals comments

Claude Approvals reads commands from comments on a GitHub pull request. Commands need a new comment from someone with write access to the repository, and a 😕 reaction signals that a command wasn't carried out in full. Here are four attempts, each with a review.

**Attempt 1**

```text
Looks good to me! @claude approve
```

The approve command has to be the comment's only text. Post `@claude approve` by itself.

**Attempt 2:** the author edits that same comment down to `@claude approve`.

Approvals doesn't count an edited comment as an approval, so this needs a brand-new comment. Editing serves the opposite purpose: to withdraw an approval, you edit or delete each of your `@claude approve` comments. An author uses the command on their own pull request when the **Claude Approvals** check's summary says that they don't count as an approval.

**Attempt 3**

```text
Fixed these: @claude approvals resolve f-1a2b3c4d
```

The resolve command belongs alone on the first line, followed by one to eight finding IDs:

```text
@claude approvals resolve f-1a2b3c4d
```

Correct placement isn't enough on its own. The command can close findings only if the policy's `findings` list names the commenter.

**Attempt 4:** a contributor with read-only access posts a correctly formatted `@claude approve`.

The format is right, but the permission is missing. Someone with write access has to post the command.